Several bedtime stories in a test batch end mid-sentence, and nobody at the children's audiobook startup can say what the batch cost. Their Claude app sits behind a wrapper that streams text and drops everything else.

An eval runner, the script that runs the app against each test input, should record three fields per case: `model`, `usage` and `stop_reason`. Without them the eval report cannot derive cost or flag truncation, which are the two gaps this team has.

Because the entry point is a streaming wrapper that doesn't surface those fields, the runner has nothing to save yet. The fix is a small additive change: the wrapper's final event gains `model`, `usage` and `stop_reason`. The same remedy applies to a streaming proxy. The runner then reads the three values from the final event and stores them with each case.